Estimating load, weighing horizontal against vertical scaling, planning failover and redundancy, and covering monitoring and alerting make up a single stage when Claude designs a system with Anthropic's Engineering plugin. The plugin's `system-design` skill calls this stage Scale and Reliability and places it at step 4 of 5. The skill is defined in `engineering/skills/system-design/SKILL.md` in the repository anthropics/knowledge-work-plugins.